**Some IDs in my `_state.json` split don't match any result row. What went wrong?**

A likely cause is that the IDs were copied from the original dataset. When hill-climbing a Claude app on an eval, `_state.json` records which cases belong to train and which to test, and those IDs have to be written exactly as they appear in the `prompt_id` field of `baseline/results.jsonl`. An eval runner that sanitizes ids for use in file paths keys its result rows on the sanitized form, so the original spelling no longer matches. Open `baseline/results.jsonl`, read the `prompt_id` values there, and record those strings. Only the spelling needs correcting: the assignment of cases to train and test is fixed once and stays as it was.